A data engineer at a lab company notices that he can use Claude Fable 5 in Cowork but not in Claude Code, and wonders why the two differ.

Data retention explains it. Claude Fable 5 is one of the Covered Models, the models that need 30-day data retention. His Claude Enterprise organization has the HIPAA configuration applied, the setting that brings local Claude Code and Cowork under its Business Associate Agreement (BAA) with Anthropic, and in those local sessions Covered Models are available and covered under the BAA.

One exception applies: Covered Models are not available in Claude Code while the organization has zero data retention (ZDR) for Claude Code, unless Anthropic has expressly authorized it for that organization. His company has ZDR for Claude Code and no such authorization, so Claude Fable 5 is unavailable to him there.